`inferenceVertexCredentialsFile`, the service-account JSON file path for Claude Desktop on 3P with Google Cloud's Agent Platform, also affects Code sessions over SSH. On a Linux or macOS host, such a session uses the file at the same place under the user's home folder on that host. If the file is not inside the home folder on the local computer, these sessions need a launcher. With the key unset, they use the file that `gcloud auth application-default login` leaves on the host.